Before installing a plugin for his team, Tomás reads through its commands to see what each one is permitted to do. One of them only reports on existing settings, and he wants to check which tools it can use.

The command is `/hookify:list` from the hookify plugin in Anthropic's claude-plugins-official repository. Its definition opens with frontmatter, the YAML block at the top of a markdown file:

```
---
description: List all configured hookify rules
allowed-tools: ["Glob", "Read", "Skill"]
---
```

The description reads "List all configured hookify rules", and the allowed tools are limited to three: Glob, Read and Skill. These match the command's steps, in which Claude loads a skill about the rule format, finds rule files with Glob and opens them with Read.